# The 0.75 MB content limit: rationale and when to move it

The content limit on Claude OpenTelemetry spans in Full content mode defaults to 0.75 MB per span. That amount accommodates a 200k-token context window of English text while remaining below the 1 MB request limit found on many observability platforms and proxies. If your platform accepts larger payloads, raise or remove the limit to preserve long prompts and responses; about 4 MB covers a full 1M-token context window. If the platform, or a proxy ahead of it, rejects large requests, set a lower limit.